**Dropping a policy file in the right folder**

Noor, a research lab's lone IT person, provisions machines with shell scripts. The lab has Macs, Linux workstations, Windows desktops, and a few people working in WSL. She wants to copy one rules file for Claude Code onto each machine and needs the exact destinations.

Claude Code supports file-based managed settings: organization policy stored in a file named `managed-settings.json`. The mechanism works on all platforms, and the path depends on the operating system:

```
macOS:          /Library/Application Support/ClaudeCode/managed-settings.json
Linux and WSL:  /etc/claude-code/managed-settings.json
Windows:        C:\Program Files\ClaudeCode\managed-settings.json
```

WSL uses the Linux path, and by default it reads only that one, so her script should place the file inside WSL as well. The file has medium priority among managed sources, below server-managed settings and plist or HKLM registry policy.